**Worked example: importing an existing Bedrock memory store into Terraform**

A team already has a memory store on Amazon Bedrock that holds user preferences, and it wants to manage that store as code. A `memory_store` is a named container for agent memories that sessions attach via `resources[]`. The Anthropic Terraform provider, which is in public beta and whose only official source address is `anthropics/anthropic`, models it as `anthropic_beta_bedrock_memory_store`.

First the team finds the store's ID. This is the unique value of the form `memstore_...`, the same one that is used to attach the store to a session. The resource exposes it as the read-only attribute `id`.

Next it writes a resource block whose label the import command will refer to:

```terraform
resource "anthropic_beta_bedrock_memory_store" "example_beta_bedrock_memory_store" {
  name        = "User Preferences"
  description = "Per-user preferences and project context."
}
```

Then it runs the import, putting the real ID in place of `<memory_store_id>`:

```shell
terraform import anthropic_beta_bedrock_memory_store.example_beta_bedrock_memory_store '<memory_store_id>'
```

The first argument is the resource type and the label joined by a dot. The second is the store's ID in single quotes.

The block above doesn't mention `deletion_protection`, whose default is `true`. With that value Terraform refuses to destroy or replace the memory store, since either action deletes it. If the team later decides to remove the store, it has to set `deletion_protection` to `false`, apply that change first, and only then destroy or replace the resource.